# The structured `/context` report in the TypeScript Agent SDK

The `/context` command in Claude Code reports how a session's context window is being used. Applications written with the TypeScript Agent SDK can read that report as data. The `SDKAssistantMessage` that delivers a `/context` result has a `context_usage` property, and its type is `SDKContextUsage`. The SDK exports this type from v0.3.232 onward.

The type is narrower than a related one, `SDKControlGetContextUsageResponse`. `SDKContextUsage` holds what an application needs in order to draw the usage breakdown and nothing more, so display fields such as `color` and `gridRows` are missing from it.

Its fields fall into three groups. The session-wide group consists of `model`, `total_tokens`, `raw_max_tokens`, `percentage` and the optional `over_limit`. Here `model` names the model of the main loop, which is the one the usage was computed for, and never a subagent's model. The second group is the `categories` array, in which every `SDKContextUsageCategory` element corresponds to one row of the usage-by-category breakdown. The third group attributes tokens to individual items: `mcp_tools`, `memory_files`, `agents` and the optional `skills`.

To produce these numbers, Claude Code sends token-counting requests to the API. Those requests are not part of the SDK's message stream, so code that iterates over messages sees the finished report but not the calls behind it.

The shape of `SDKContextUsage` grows by addition. When Claude Code has new data to report, it adds an optional field and leaves the existing fields as they are. An application should therefore read the properties it knows and skip any that it does not recognize.